**Clicking a point or an element with Claude's browser toolset**

An ordinary left-click on a web page can be directed either at a position or at a specific element. In the browser toolset of the Claude Messages API, one tool covers both cases. It accepts a viewport coordinate, measured in pixels within the browser viewport, or an element reference such as "ref_7" obtained from a prior `read_page` or `find` call. That tool is named `left_click`, and the type describing its input is `BrowserLeftClickInput`.